**`bootstrapUrl` for Claude Desktop**

`bootstrapUrl` is the MDM key in Claude Desktop's managed configuration that points the app at a Claude apps gateway, the self-hosted service between clients and a model provider. Its value is the gateway's public URL followed by a fixed path:

```
<listen.public_url>/user/bootstrap
```

The key is half of the setup: the user's gateway policy must also opt in with a `desktop` key. The gateway server must run Claude Code v2.1.203 or later. After connecting, Claude Desktop routes model requests from every enabled tab through the gateway.